The **Add a repository** dialog, which an Owner or Claude Ship admin uses while setting up Claude Code's Code Review, loads only part of a long repository list. A repository that isn't visible may therefore just be outside the loaded part. Searching for it by name is the first step. If the search finds nothing, consider access next, since the dialog lists only repositories that the Claude GitHub App can access.